An engineer who should review reported vulnerabilities, update their status, and start fixes in Claude Security (beta, Enterprise plans) fits the Triage role. Someone who has to manage findings, project settings, and other people's access needs the Full role instead. The remaining option is View. All three are assigned per project by clicking "Share" inside the project, and sharing with the entire organization is possible as well.